**Key access that ignores the source identity**

S3 permissions of the transcripts and review roles in an Enterprise Frontier Safeguards (EFS) bucket depend on `aws:SourceIdentity`, the session's source identity. Their permission on the bucket's KMS key does not. To call `kms:GenerateDataKey` or `kms:Decrypt` on that key, the request has to come through S3, checked by `kms:ViaService`, and no second condition applies. The verify role's policy contains the same grant. In all three policies of the Amazon S3 Terraform file, published as a review copy, its Sid is `EncryptAndDecryptThroughS3`.